A C# agent loop built on the Claude API's beta tool runner can stall when the loop body changes state but never records the turn. Normally the runner executes the requested tools and adds the assistant message and tool results to its history. Once the state is marked as modified, it does neither for that iteration: no tool runs and nothing is appended. The two calls that set this mark are `SetParams()` and `PushMessages()`. After using one, the developer supplies both the assistant turn and a tool result so that the conversation can advance.